"I can't look that up online" is the gist of what a wine importer's agent reports when asked for vintage notes from a producer's website. The agent runs on a self-hosted Claude Managed Agents server whose settings file has no web settings at all.

The `web_search` and `web_fetch` tools depend on `web_tools.enabled` (environment variable `CMA_WEB_TOOLS__ENABLED`), which defaults to `false`. The importer can set it to `true` in the YAML settings file and restart the server.

A second route exists, and it can surprise an operator. Once any other `web_tools` setting is present, the default of `web_tools.enabled` becomes `true`. One such setting is `web_tools.max_content_tokens` (`CMA_WEB_TOOLS__MAX_CONTENT_TOKENS`), the most tokens of one fetched page that `web_fetch` returns to the model. It has no default, and adding it alone turns both tools on.

With Docker Compose, apply the edit and check for `healthy`:

```bash
docker compose restart cma-server
docker compose ps cma-server
```